The internal-investigation skill of Anthropic's employment-legal plugin, in the claude-for-legal repository, sets rules for when matter workspaces are enabled. Claude is to load the active matter's `matter.md`, which supplies matter-specific context and overrides, and to write outputs to the matter folder:

```
~/.claude/plugins/config/claude-for-legal/employment-legal/matters/<matter-slug>/
```

The skill also tells Claude never to read another matter's files unless `Cross-matter context` is `on`.